# Code review: a shell script that reads Claude API Compliance Settings

The submitted script is meant to print whether the Compliance API is enabled, using the Claude API's beta organization endpoint Get Compliance Settings.

```bash
# Submitted version (incorrect)
curl "https://api.anthropic.com/v1/organizations/compliance_settings/$ORG_ID" \
    -H 'anthropic-version: 2026-10-21' \
    -H "Authorization: Bearer $ANTHROPIC_API_KEY" \
  | jq '.state == true'
```

**Comment 1: remove `$ORG_ID`.** Every organization has exactly one Compliance Settings resource. It is a singleton and is addressed without an identifier, so the path ends at `/v1/organizations/compliance_settings`.

**Comment 2: `state` is not a boolean.** It is not a bare string either. Here is a sample 200 body:

```json
{
  "state": {
    "type": "enabled"
  },
  "type": "compliance_settings",
  "access_transparency": {
    "type": "disabled"
  }
}
```

The `state` value is a `BetaComplianceSettingsState` object, either `BetaComplianceSettingsStateEnabled` or `BetaComplianceSettingsStateDisabled`. Compare `state.type` with `"enabled"` or `"disabled"` to learn whether the Compliance API is on.

**Comment 3: pick the right `type`.** The top-level `type` of the `BetaComplianceSettings` object is always `"compliance_settings"`, so it says nothing about whether the Compliance API is enabled.

**Comment 4: plan for a missing field.** If the script later reads `access_transparency`, note that this field is also an object with a `type` key, and that it is optional in the response.

```bash
# Revised version
curl https://api.anthropic.com/v1/organizations/compliance_settings \
    -H 'anthropic-version: 2026-10-21' \
    -H "Authorization: Bearer $ANTHROPIC_API_KEY" \
  | jq '.state.type == "enabled"'
```